A community radio station uses Claude Fable 5.2 for two jobs. Producers chat with it to polish show notes while on deadline, and a separate unattended run researches guests overnight. With one shared setting, either the producers wait or the research feels thin.

Give each job its own effort level. `medium` suits chat, interactive coding, and everyday knowledge work, which describes the show notes. `high` suits research, hard coding, agentic work, and long unattended runs, which describes the guest dossiers. The trade is speed against quality: moving from `medium` to `high` raised scores on most of the coding and knowledge-work evaluations that Anthropic tracks, but it uses more tokens, and turns take noticeably longer to finish. Nobody is waiting on the overnight run, so the longer turns matter little there. The station's own evals should confirm that `medium` holds up for the producers.